**Q: If I carelessly run `git add` after a Claude Security fix run, the suggested patches shouldn't get picked up, should they?**

They shouldn't, and the Claude Security plugin for Claude Code guards against exactly that. Its script `patch_artifacts.py`, which renders the patch files, fences the report directory with a `.gitignore` when the directory lacks one. The file contains this pattern:

```
*
```

The purpose is that a stray `git add` never sweeps a suggested patch into a commit. Note the condition: the script adds this `.gitignore` only when the report directory doesn't already have one.